Before selecting **Legacy ZDR** (Legacy Zero Data Retention) to take a workspace off a customer-owned bucket, consider whether you will want Enterprise Frontier Safeguards (EFS, in beta) again. That selection in the Claude Console removes the workspace from EFS. For Claude Models on Google Cloud (Anthropic managed), the way to resume afterward is a newly created workspace, set up on the **Enterprise Frontier Safeguards** card.